**Where identity setup ends and Claude Code deployment begins**

Single sign-on (SSO), SCIM user provisioning, and assigning seats are all configured on the Claude account. The remaining questions for an administrator are who authenticates and bills the usage, how policy gets onto developer machines, which tools, commands, and integrations are permitted, how spend and adoption are tracked, and what data retention and compliance posture apply. Answered in that sequence, they form the five Claude Code deployment decisions: API provider, settings delivery, enforcement, usage visibility, and data handling.